Norwegian Bank Investment Management (NBIM), the manager of Norway's sovereign wealth fund, included custom MCP integrations in its Claude implementation. MCP stands for Model Context Protocol. According to Anthropic's financial services guide to building autonomous AI agents, these integrations connected Claude to NBIM's internal data sources, and one of those sources was the organization's Snowflake data warehouse.